**Scanning rules for Agent Skills discovery**

Agent Skills discovery, the scan for subdirectories containing `SKILL.md`, comes with three practical rules. Skip directories that won't contain skills, such as `.git/` and `node_modules/`. Optionally respect `.gitignore` to avoid scanning build artifacts. Set reasonable bounds, for example a max depth of 4-6 levels and a max of 2000 directories, to prevent runaway scanning in large directory trees.